The `setup-zoom-webhooks` skill of the Zoom plugin in anthropics/knowledge-work-plugins names four official webhook sample repositories published by Zoom on GitHub. `zoom/webhook-sample` is the Node.js sample and `zoom/webhook-to-postgres` is the PostgreSQL one. `zoom/Go-Webhooks` is listed under Go/Fiber, while `zoom/zoom-webhook-verification-headers` is listed under header auth. Community repositories and multi-language samples appear in separate tables of the same skill.